The scientific-problem-selection skill belongs to the bio-research plugin in Anthropic's GitHub repository anthropics/knowledge-work-plugins, and its instructions are in the file `bio-research/skills/scientific-problem-selection/SKILL.md`. It is written for scientists, and its description names four kinds of need: research problem selection, project ideation, troubleshooting stuck projects, and strategic scientific decisions. The bio-research plugin that contains it packages MCP server integrations and analysis skills for life science researchers.